The main agent of a language school's worksheet generator runs on an ordinary priced model, so its developer cannot see why asking for a $7.00 limit makes creation fail with a 400.

A Claude Managed Agents session budget measures list cost, the session's usage at public list rates, so every model involved needs a list price. A budgeted create is a 400 if the agent uses an unpriced model, and equally if any roster agent (one that the main agent may delegate to) does, including the advisor's model. The developer has to check each of them and either switch to priced models or create the session without `budget`.

A related case arises mid-run. If a running budgeted session's usage comes to include an unpriced model, changing the budget is rejected. Resuming then requires removing it with `budget: null`, and a removed session budget cannot be re-added.